**My Claude Tag `bearer` credential sets two headers. Can I update just one of them?**

No, send both. In the Claude Tag API (beta, Claude Enterprise organizations only), an update's `auth` replaces the whole object for `bearer` and `basic` credentials. For `bearer`, which adds HTTP headers to Claude's request, the secret to send is `headers` with every header and its value:

```json
{
  "auth": {
    "type": "bearer",
    "headers": [
      {"name": "Authorization", "value": "Bearer YOUR_NEW_TOKEN"},
      {"name": "X-Account", "value": "YOUR_ACCOUNT"}
    ]
  }
}
```

A `basic` credential works the same way: send `username` and `password` together. Both fields are secret, so responses don't return them, and you need your own copy.